Scheduling a Zoom meeting for an authorized user takes one POST request sent with that user's access token as a Bearer credential. Four body fields describe the meeting, and `type: 2` marks it as scheduled:

```javascript
{
  topic: req.body.topic,
  type: 2, // Scheduled meeting
  start_time: req.body.start_time,
  duration: req.body.duration
},
{
  headers: { Authorization: `Bearer ${req.zoomToken}` }
}
```

Here `req.zoomToken` is the user's access token. In "Building a SaaS App with Zoom OAuth Integration", a guide from the partner-built Zoom plugin in Anthropic's knowledge-work-plugins repository, the request goes to `https://api.zoom.us/v2/users/me/meetings`.